Claude Haiku 4.5 is the model used in the examples of Claude Academy's "Claude with Amazon Bedrock" course. It belongs to Claude Haiku, the fastest of Claude's three model families, which is optimized for speed and cost efficiency. The course also introduces Claude Opus and Claude Sonnet, which share core capabilities such as text generation, coding and image analysis with Haiku.